**Where a telemetry destination's last error now lives**

To find a beta telemetry destination's most recent error or success, look at `last_error`, `last_error_at` and `last_success_at` inside `delivery_health.traces`; they used to sit straight under `delivery_health`. When a destination is deleted, the API's response has `telemetry_destination_id`, where it once had `id`. The beta resource's fields now match the generally available API, and it sends no beta value by default. All of this is one breaking change, made on 2026-12-16 in Anthropic Terraform provider 0.3.0.